**$0.142 to $0.119 to $0.055 per task**

Two moves account for the price path of a retail agent benchmark on earlier Claude models. The drop from $0.142 to $0.119 USD (17%) came from running Claude Opus 5 at `low` effort instead of its default, which cut output tokens by 34% without changing the number of calls. Swapping in Claude Sonnet 5, still at `low`, reached $0.055 USD, a 61% total reduction, with 75.4% of held-out tasks passed. Anthropic found both on tau2-bench retail, with caching on, during its first search with the Claude API skill's `hillclimb` command on September 6, 2026.